**My script marks a project "deleted" whenever the lookup returns 404**

*After a Delete project call fails, I run Get project details and treat 404 as success. A reviewer flagged this. Isn't "not found" the same as deleted?*

Your reviewer is right. For a project in the new projects experience, the Compliance API's 404 carries meaning only when a read such as List projects returned that project just before the delete. Even then, it means the project is usually gone, which is short of proof. Any other 404 shows nothing either way, and neither does a 403. If the lookup returns the project, it is not deleted yet.

Add a read before the delete so that a later 404 is informative. A 200 from Delete project does confirm that the project is gone. These endpoints are for Claude Enterprise organizations.